**Path A in the claude-for-manufacturing geometry estimate**

Path A of the geometry estimate contract in Anthropic's claude-for-manufacturing plugin covers a request that arrives as text specs with no drawing. It supports a ROM only, meaning an estimate that is never a firm quote. The estimate sets `drawing_revision_priced_to: null` and `origin: built_from_text`, and its features carry `reading_basis: from_text`. An item the text leaves out, such as an unstated tolerance, is listed in `unreadables` because a firm price depends on it.

```yaml
geometry_path: A
drawing_revision_priced_to: null
model: { origin: built_from_text }
features:
  - { type: through-bore, count: 1, dimension: "Ø0.500 in", tolerance: null, tolerance_driver: false, surface_finish: null, reading_basis: from_text, source_ref: "rfq email, para 3" }
```